Rosters and dynamic workflows are the two ways a Claude Managed Agents (beta) agent uses other agents: a roster lists agents to delegate to, and a workflow runs many agents in phases. Simple or single-step agents need neither, and the same holds for an agent answering one question at a time when answering needs no fan-out. If such an agent delegates a question's reading to copies of itself, it gets a roster with workflows disabled. A requested team of helpers or specialists gets workflows enabled.